**Study dialogue: Compliance API transcripts and Inference hooks in Claude Enterprise**

*Learner:* The Compliance API has "remote" and "local" session paths. What separates them?

*Tutor:* Where the session lives. On August 3, 2026, the API began returning transcripts of Cowork sessions started on claude.ai web or mobile; those are remote. On August 11, 2026, it added Cowork and Claude Code sessions running on users' own machines; those are local. Each release was a beta for Claude Enterprise organizations.

*Learner:* Do the two families offer the same calls?

*Tutor:* Nearly. Compare what those releases introduced:

```
GET /v1/compliance/apps/sessions/remote
GET /v1/compliance/apps/sessions/remote/{session_id}/messages

GET /v1/compliance/apps/sessions/local
GET /v1/compliance/apps/sessions/local/{session_id}
GET /v1/compliance/apps/sessions/local/{session_id}/messages
```

The bare path lists sessions, across the whole organization in the local case, and `/messages` returns one transcript. The local release also included a call for a single session's metadata.

*Learner:* Was a new credential needed?

*Tutor:* No. The existing Compliance Access Key works, with the `read:compliance_user_data` scope.

*Learner:* These calls only read. Can anything stop a prompt?

*Tutor:* Inference hooks can. They entered beta for Claude Enterprise organizations on August 5, 2026. The organization points Claude at its AI security server, and every governed prompt in claude.ai, Cowork and Claude Code waits for that server to answer allow or deny before inference goes ahead.

*Learner:* What if the call to the server fails?

*Tutor:* Failure handling is configurable. Requests to the server are signed, and each denial is written to the compliance Activity Feed.